**Our FAQ widget on Claude gives solid replies at a price we're fine with. My lead wants to "tune the reasoning" anyway. Worth it?**

What you describe is the case for leaving things alone. Claude's default for thinking (its reasoning ahead of an answer) is to think when a request calls for it and to leave the text of that thinking out of the response. Keep that default when your app shows only answers and both their quality and their cost meet your needs.

If the real motive is speed, meaning your lead wants the same response written sooner, the feature for that on Claude Platform is fast mode.